**The removed v2 session API in the Claude Agent SDK for TypeScript**

`unstable_v2_createSession`, `unstable_v2_resumeSession`, `unstable_v2_prompt`, `SDKSession` and `SDKSessionOptions` made up the v2 session API of the Claude Agent SDK for TypeScript. The API was deprecated in version 0.2.133 and removed in version 0.3.142 as a breaking change, so code that uses those names has to be migrated when it moves to 0.3.142 or later. The replacement is `query()`. It accepts an `AsyncIterable<SDKUserMessage>` for a multi-turn conversation, and `options.resume` continues an existing session.